A fresh task budget begins with any user message that has no tool results, because such a message opens a new agentic turn. A common example is the follow-up sent after Claude ended its turn when the budget ran out:

```json
{ "role": "user", "content": "Continue." }
```

One caveat applies today: as long as the history of earlier turns remains in the context, the countdown still counts it. Task budgets, which give Claude an advisory token total per turn, are a Claude API beta that uses the header `task-budgets-2026-03-13`.